**Values accepted by `event_deltas[]`**

`event_deltas[]`, on the Claude API's beta Stream Session Thread Events endpoint for Managed Agents, lists the event types that a connection previews while they are being produced. It has two allowed values, `"agent.message"` and `"agent.thinking"`. The parameter takes one or more event types and may be repeated, as in this request for both:

```
GET /v1/sessions/{session_id}/threads/{thread_id}/stream?event_deltas[]=agent.message&event_deltas[]=agent.thinking
```

The server sends previews only for the types that were requested.